`GET /v1/organizations/analytics/usage` and `GET /v1/organizations/analytics/cost` are the two endpoints of the Usage and Cost Analytics API, a beta part of Claude Platform served from `https://api.anthropic.com`. The `/usage` endpoint returns token and request counts, and the `/cost` endpoint returns spending in USD. Each one reports an Anthropic organization's history and can break it down by dimensions such as `model`, `workspace_id`, `api_key_id`, `service_tier`, `product` and `actor`.